**What is this "Your default is now Sonnet 5.6" message in Claude Code?**

*I never changed my settings, yet it showed up when I opened the terminal. Pro plan.*

On Pro, Max, and Ultra plans, Claude Code might rewrite your user settings if Sonnet 4.6 is saved there as the model, replacing it with the `sonnet` alias. The next time you start Claude Code in the terminal, you see a notice like this:

```text
Your default is now Sonnet 5.6, as 4.6 left the model list
```

Anthropic removed Sonnet 4.6 from the model list for these plans on December 17, 2026. To keep working on it, start a session with `claude --model claude-sonnet-4-6`.